**I write a lot of Python with Claude and I'd like it to catch type errors and jump to definitions the way my editor does. Is there a plugin for that?**

MSApps Python LSP is listed in the Claude marketplace for this purpose. It is made by MSApps, and its listing describes it as "Real-time Python code intelligence for Claude." The plugin provides four capabilities: type errors, go-to-definition, find references and hover. All four come through the Pyright language server, the program that analyzes the Python code and answers these queries. Go-to-definition locates where a name is defined, find references lists the places where a name is used, and hover supplies type information. The marketplace page has an Add to Claude button for the plugin.